# Questions and Answers on Skills and Context

The answers below report the guidance of the skill-development skill, which belongs to Anthropic's plugin-dev toolkit for Claude Code plugins.

**What does a skill add to Claude?**
A skill is a modular, self-contained package of specialized knowledge, workflows and tools that extends Claude's capabilities. The guidance compares skills to "onboarding guides" for particular domains or tasks, and says they give a general-purpose agent procedural knowledge that no model can fully possess, making it a specialized agent.

**Does all of that material sit in context at once?**
No. Skills rely on progressive disclosure, a loading system with three levels meant to manage context efficiently. Only the metadata, the skill's name and description at roughly 100 words, is always present. The body of the `SKILL.md` file, under 5k words, arrives when the skill triggers. Bundled resources come in as Claude needs them.

**How much can be bundled?**
The third level is labeled unlimited. The stated reason is that scripts can be executed without being read into the context window.

**Which bundled files are meant to be read?**
The `references/` directory holds documentation intended to be loaded as needed to inform Claude's process and thinking. Company policies, domain knowledge, database schemas, API documentation and detailed workflow guides are the listed uses. These files keep `SKILL.md` lean, since they load only when Claude determines they are needed.

**What if a reference file is very long?**
For files of more than 10k words, the recommended practice is to include grep search patterns in `SKILL.md`.